Each quarter, Lucien, who builds tools for a chain of fitness studios, gets the same request: show class attendance with studios down the side and months across the top, totaled, counted and averaged. A flat list of records does not give managers that cross view. In the DevExpress Blazor Components plugin from the Claude marketplace, the skill for this is devexpress-blazor-pivot-table. It builds and configures the DevExpress Blazor Pivot Table, named DxPivotTable, an interactive pivot grid, or cross-tab analysis component, for Blazor. A cross-tab summarizes values where row groups meet column groups. The skill is used for pivot-style row and column aggregation such as sum, count and average, which covers all three figures Lucien's managers want.